**Does fast mode carry over to a fallback model?**

*Original call had `speed: "fast"`. Keep it on the retry?*

Only if you have fast mode on the fallback model itself. Otherwise, delete `speed: "fast"` from the retry. Having it on the Claude model that refused tells you nothing about the second model, which validates your retry like any other request. A handy rule for retry code is to look at the target model first, copy `speed: "fast"` across when fast mode is available to you there, and remove the field in every other case. This applies to retries that you build yourself. If the retry also redeems fallback credit, confine your edits to what the fields-that-must-match rules allow.